**Managing organization invitations through Anthropic's API**

Inviting someone to an organization by email, seeing the organization's invites, looking up one invite and deleting a pending one are four separate tasks. Anthropic's beta organization API gives each of them its own operation, named Create Invite, List Invites, Get Invite and Delete Invite respectively. These four operations make up the Invites group of endpoints, and the path they share as a root is shown below.

```
/v1/organizations/invites
```